# How to confine a Claude Tag credential to one Slack channel

Claude Tag, which is Claude working in Slack channels, uses connector credentials wherever an admin applies them. Limiting one to a single channel takes three steps.

**Avoid the default first.** The first credential added for a service on the **Claude's connectors** tab applies in all of Slack the moment it is saved. A credential meant for one channel should not be created that way.

**Step 1: Apply it to the channel and nowhere broader.** Choose one route:

- *A bundle* (a group of access applied together) whose **Where it applies** list contains only that channel.
- *The channel's page.* Under **Claude's access**, click **Add** and select **Connector**. On the dialog's **Connectors** tab, pick the service under **Connect new** and click **Continue**. The credential typed into the connect form goes to that channel only.
- *An existing connector's page.* If the connector is already on the **Claude's connectors** tab, open the **⋮** menu at the top of its page and select **Add credential**. The new credential stays off everywhere until you pick it in the channel's row under **Assign access**. Select **Add place** when the channel isn't listed.

**Step 2: Keep the channel private.** Access on a public channel reaches anyone who joins and can carry over to public code channels (channels dedicated to one piece of work) started from it.

**Step 3: Verify.** Go to `claude.ai/admin-settings/claude-tag`, open the **Channels** tab under **Claude's access**, and open the channel. Its **Claude's access** table lists the access that reaches it, with items from a bundle shown under that bundle's row. The **Inheritance** column tells you whether each bundle, and each item outside a bundle, was added on the channel's page or inherited from the workspace or from **Slack**.